Ending sandbox pods for a Kubernetes upgrade of self-hosted Claude Managed Agents takes three commands per environment, issued after sessions are done. Only the namespace following `-n` differs between environments.

```bash
kubectl -n cma scale deployment cma-dispatcher --replicas=0
kubectl -n cma wait --for=delete pod -l anthropic.com/role=dispatcher \
  --field-selector=status.phase=Running --timeout=2m
kubectl -n cma delete pod -l anthropic.com/role=sandbox
```

The last command removes the sandboxes. The first two, including a wait of up to 2 minutes, stop the component that manages them: the dispatcher, deployed as `cma-dispatcher`.